**How to run a provider review of Claude Code**

Most security teams already keep a checklist for SaaS providers. Anthropic's enterprise guide to securing coding agents, dated November 23, 2026, advises holding AI providers to a similar one. These steps apply that advice using what the guide states about Claude Code.

1. **Check identity and access.** Claude Code offers single sign-on and role-based access control (Enterprise).
2. **Read the training terms.** Anthropic says it doesn't train generative models on code or prompts under its commercial terms, unless the organization has chosen to share that data.
3. **Ask about retention and misuse detection.** Enterprise Frontier Safeguards, which the guide described as rolling out in phases, pairs the privacy of zero data retention with safeguards for detecting misuse across highly capable models. Customers can encrypt data with their own keys and keep it in storage they control for a limited time.
4. **Note the scope of BAA coverage.** A BAA (business associate agreement) on Enterprise covers the Claude Code CLI and the desktop app's Code tab in local mode, once the HIPAA configuration is applied.
5. **Match encryption to the cloud platform.** The options are customer-managed keys in AWS KMS on Amazon Bedrock, CMEK on Google Cloud, or Microsoft Foundry's Hosted on Azure option.
6. **Collect the attestations.** A SOC 2 Type 2 report and an ISO 27001 certificate are in the Anthropic Trust Center.
7. **Ask whether an incident can be reconstructed.** The guide ties this to compliance and to improving security over time. It counts session telemetry export, an audit API (Enterprise) and named known gaps as a good answer, and it rates "Logs are available on request." as weak.